An organization that runs a proxy or tunnel to its inference provider on every device can point Claude Desktop 3P at that local program by entering `localhost`, `127.0.0.1`, or `[::1]`, with either `http://` or `https://`. Without such a proxy on each machine, a local address should not be used, because whichever program answers there receives the model requests. All devices need Claude Desktop 1.52386.0 or later for this. The address goes into the **Gateway base URL**, **Bedrock base URL**, or **Vertex AI base URL** field, which otherwise expects an `https://` URL, on the Enterprise Admin Console's **Connection** page.